A script that takes an environment through its whole life on Claude Models on Google Cloud (Anthropic managed) meets a new Google Cloud IAM permission at each step. It makes the environment with `POST /v1/environments` (`environments.create`), finds it with `GET /v1/environments` (`environments.list`), edits it with `POST /v1/environments/{environment_id}` (`environments.update`), archives it with `POST /v1/environments/{environment_id}/archive` (`environments.archive`) and removes it with `DELETE /v1/environments/{environment_id}` (`environments.delete`). Two further permissions complete the set of seven: `environments.get` and `environments.processWork`.